A wedding-planning site written in PHP is about to route its vendor-matching agent's model calls through the company's new in-house model gateway. The developer is reading through the session-creation request to see whether anything in it depends on the old provider, `vertex`.

One field does. Self-hosted Claude Managed Agents offers async tools with `anthropic`, `bedrock`, `vertex`, and `foundry`, but not with `gateway`. When creating a session on a `gateway` server, leave out `async_tools`, which is spelled `asyncTools` in PHP and Java and `AsyncTools` in C# and Go. The same instruction applies to a server in AWS GovCloud. The agent's custom tools, MCP tools, and worker-run tools need no such change, since they are available with every provider.